A Windows SSH host calls for a helper script on the user's own device, whose Google access token Claude Desktop hands to the host. On macOS or Linux hosts, users instead sign in to Google on the host itself, which leaves the gcloud sign-in or credentials file readable by root and the SSH user. Any credentials file belongs under the user's home directory, in matching locations on both machines. This is how SSH Code sessions work on Claude Models on Google Cloud (Anthropic managed), from Claude Desktop 20.12914.0, with gcloud sign-in, a credentials file, or in-app Google sign-in with wider-than-default scopes.